**What to do between a failing score and an upgrade decision**

A team whose model falls short of its required eval score has work to do before choosing a bigger model. First it studies the failures for a common thread. Next it picks remedies for answers that the document does not support, and then it puts those remedies into the prompt. After that, the unchanged test cases run again on the unchanged set of models. Finally, the team reviews all result columns and decides whether to upgrade. Claude Academy's Introduction to Evals course teaches this sequence as a five-step, prompt-first workflow.